Defining tools gives a Claude Platform developer more to do than naming them. The developer specifies a schema for each tool and writes an effective description of it. The same area of tool use includes control over when Claude calls the tools. With the beta tool runner in Anthropic's SDKs, tools are first defined using SDK helpers; in Python, the `@beta_tool` decorator defines them with type hints and docstrings.